# How to delete an organization webhook endpoint with curl

This procedure uses the Claude API's beta Delete Organization Webhook Endpoint method from a shell.

**1. Set two variables.** Put the ID of the endpoint to remove in `WEBHOOK_ENDPOINT_ID` and your key in `ANTHROPIC_API_KEY`.

**2. Send the request.**

```bash
curl https://api.anthropic.com/v1/organizations/webhooks/$WEBHOOK_ENDPOINT_ID \
    -X DELETE \
    -H 'anthropic-version: 2026-10-21' \
    -H 'anthropic-beta: webhooks-2026-10-07' \
    -H "Authorization: Bearer $ANTHROPIC_API_KEY"
```

The two `anthropic-` headers in this command differ in status. For this method `anthropic-version` is an optional string. The `anthropic-beta` header, an array of AnthropicBeta values, is mandatory and has to contain `webhooks-2026-10-07`.

**3. Check the reply.** Success is HTTP 200 with a JSON body shaped like this:

```json
{
  "id": "id",
  "type": "webhook_endpoint_deleted",
  "webhook_endpoint_id": "webhook_endpoint_id"
}
```

Take the deleted endpoint's ID from `webhook_endpoint_id`. The `id` field duplicates that value and is deprecated.

**4. If you get `404` instead,** consider whether your organization has access yet. Anthropic switches organization webhook endpoints on one organization at a time, and a command that is correct in every detail still returns `404` until yours has been switched on.